Halfway through a spoken brainstorm about her podcast's next episode, Renée remembers that she told Claude to hand over audio from her conversations automatically. She now prefers to be asked about each one and doesn't know where that choice is kept.

Voice recording sharing is managed on Claude Mobile under Settings > Privacy. There Renée can switch from "Always allow" to "Ask each time," or turn off Allow us to use your voice data to stop sharing new recordings with Anthropic. Because she is already in voice mode, she can also get there from the settings button in the bottom left corner. Turning the setting off doesn't delete recordings she has already shared; "Delete shared recordings" does that. The setting is currently only in Claude for iOS and Android, for Free, Pro, Max, and Ultra plans.